**Questions about plans and beta status for Claude artifacts**

Several kinds and features of Claude artifacts carry conditions. These answers pair each with what it is for.

*Which plans have Claude Motion?* Claude Motion is in beta on Team and Enterprise plans. Use it for an animated explainer, chart or product walkthrough.

*Are Claude Sheets and Claude Data the same thing?* No. Claude Sheets is a spreadsheet with formulas, such as a budget or forecast, that you edit together with teammates and Claude. It is in beta on paid plans. Claude Data is a dashboard of charts and numbers drawn from your data, meant for quick, exploratory questions, and it is available on paid plans. Pick Claude Sheets when people need to work on formulas together, and Claude Data when you want a fast look at what the numbers show.

*What should a team use to run a retro?* Claude Whiteboards fits. It is a shared board where a team and Claude map out ideas, for a retro or a launch plan, and it is in beta on paid plans.

*Does a custom artifact have plan conditions too?* Two features do. A custom artifact is an interactive page that Claude builds from scratch, and both saving what people enter and using connected tools need a paid plan. To save entries, tell Claude what the artifact should keep. Those entries remain the next time anyone opens it, even after Claude changes the artifact, and each artifact has a storage limit that the Help Center lists.